Giving instructions in natural language, from inside a preferred coding agent, is how a data engineer on Google Cloud is meant to work with one plugin in the Claude marketplace. Its listing presents it as an expert assistant that the user drives through such prompts, for jobs that include transforming data with dbt and orchestrating workflows. That plugin is Data Agent Kit Starter Pack.